**Q: I run onboarding for new engineers. I'm thinking of letting them ask an AI coding agent about our repo while keeping our written docs. Is that the way Anthropic sees it working?**

That matches Anthropic's description. In "How to scale agentic coding across your engineering organization," Anthropic says new engineers can query codebases directly with agentic coding tools to understand architecture, dependencies and implementation patterns. It describes this as complementing traditional documentation, so keeping your written docs fits the approach. The benefit the article claims is a shorter time before new hires contribute meaningfully. Faster onboarding is one of four common applications that the article names, alongside legacy system modernization, incident response assistance and broader technical participation.